**When a Claude API request hits the prompt cache and another pricing rule applies too, which one wins?**

Neither overrides the other. Prompt caching multipliers stack with other pricing modifiers, including the Batch API's 50 percent discount and the 1.1x data residency multiplier for US-only inference, which applies to Claude 4.6 and later models.

Take Claude Sonnet 4.6, with base input at $3 per million tokens and a cache read multiplier of 0.1x. An ordinary cache read costs $0.30 per million tokens. With the Batch API discount on top, it works out to $0.15. In a non-batch request that sets `inference_geo: "us"`, it works out to $0.33. Other models have different cache read multipliers, as low as 0.025x, so start from the rate for the model you use.